Staff at a seed-breeding company reach Claude in five ways: from a shell, from a desktop app that handles multi-step work, from their mail client, from a browser extension, and from a research tool. A developer writing the onboarding wiki has left a blank column headed "uses our key?" beside each one.

All five rows get a yes on Claude Enterprise with customer-managed encryption keys (CMEK), the arrangement in which the company's own key encrypts its data. The key covers:

* Claude Code on the CLI, including message content
* Cowork in Claude Desktop
* Office agents, including Claude for Outlook
* Claude in Chrome
* Claude Science, which is in beta

The wiki should keep the wording exact for the first row. It is the CLI that is listed as covered, while Claude Code on the web is off in CMEK organizations.